`httpx2` is a library that installs along with version 1.0 and later of the Anthropic Python SDK. Earlier SDK versions use `httpx` instead. The library matters when streaming Claude replies from the Messages API, because a dropped connection raises its `httpx2.TransportError`, and code imports the library in order to catch that error.

```python
import anthropic
import httpx2
```